Getting the right context to the right person without more meetings, handoffs or reliance on what was in someone's head became the challenge as Tribe AI scaled. The company responded by recording engineers' decisions as they are made, in a shared knowledge system that newcomers plug into. By their third day, CTO Pooja Brown told Anthropic, those engineers know exactly what to do. Her name for the system was a "Git-based brain."